**Response of Voyage AI's HTTP embeddings API**

Voyage AI's HTTP embeddings API answers with a JSON object containing the embeddings and the token usage. Anthropic's Claude Cookbooks embeddings guide shows this response for two sample texts:

```
{
  "object": "list",
  "data": [
    {
      "embedding": [0.02012746, 0.01957859, ...],
      "index": 0
    },
    {
      "embedding": [0.01429677, 0.03077182, ...],
      "index": 1
    }
  ],
  "model": "voyage-2",
  "usage": {
    "total_tokens": 10
  }
}
```

`object` is `"list"`, each item in `data` holds an `embedding` and an `index`, `model` names the model, and `usage` reports `total_tokens`.